**Is there a flag that makes Anthropic mount my repository?**

*I've read all my `ant` CLI options twice. Which one asks Anthropic to mount a GitHub repo or some files into a Claude Managed Agents self-hosted sandbox?*

You can stop looking, because Anthropic doesn't mount files or GitHub repositories into self-hosted sandboxes. In Claude Managed Agents (beta), the session-specific inputs in a self-hosted sandbox are the ones your own launch code places there. That code is your spawn script or `--on-work` handler, which `ant beta:worker poll --on-work` calls after it claims work for a session.

Have the code that creates the session store a reference, such as a commit SHA or an S3 path, in the session's `metadata`. Your handler retrieves the session, reads the reference, and stages the files into the working directory before any tool runs.